# Worked example: maintaining a federation rule without an Admin API key

An administrator has an Admin API key and plans to inspect a federation rule in the Claude API, add a workspace to it, and archive a second rule. Federation rules belong to workload identity federation (WIF), and their endpoints are listed in the Claude API's beta reference.

The Admin API key can't be used for this job. Every federation issuer and federation rule endpoint needs an OAuth access token carrying the `org:admin` scope, and Admin API keys are not accepted. Such a token comes either from the `ant auth login` command with that scope or from a workload identity federation rule. The administrator uses the command:

```
ant auth login --scope org:admin
```

With the token in hand, the administrator reads the first rule and then lists its workspaces:

```
GET /v1/organizations/federation_rules/{federation_rule_id}
GET /v1/organizations/federation_rules/{federation_rule_id}/workspaces
```

The wanted workspace is missing from the list, so the next call adds it. The path stays the same and the method changes to `POST`:

```
POST /v1/organizations/federation_rules/{federation_rule_id}/workspaces
```

Had the rule itself needed a change, the call would have been Update Federation Rule, a `POST` to `/v1/organizations/federation_rules/{federation_rule_id}`.

Last comes the second rule. Substituting that rule's ID, the administrator archives it:

```
POST /v1/organizations/federation_rules/{federation_rule_id}/archive
```

Each of these requests, reads and writes alike, falls under the `org:admin` token requirement.